Five people at a podcast production studio share a Claude Team plan. Their one developer would like to prototype a script that turns transcripts into show notes through the Claude API, and she assumes she must ask the owner for a separate budget before sending a single request. She should check the plan first. On October 7, 2026, Claude Max, Ultra, and Team plans began including monthly API credits.

The studio's Team plan is one of the three plans named, and a Max or Ultra subscriber is in the same position. The credits are monthly and have to be claimed; Anthropic's guide "API credits for Max, Ultra, and Team plans" explains how. Once the studio has claimed them, the developer can put them toward the API calls of her show-notes prototype.